**Why `system` can be omitted later but files can't be removed**

Continue requests on the Claude Messages API leave out `system` and `tools` because the server kept the values from the create request, along with the conversation sent to the model and a fingerprint that checks fixed fields on later turns. No equivalent copy is made of files; only a reference to each one is held. Developers using message threads (beta) need to keep all files from the conversation available until they stop using the thread.